An expert in a particular organism, tissue or cell type can build a project around that expertise and keep both the research question and the method open. Doing so makes room for several questions and a range of tools. A researcher who works on Drosophila neural development and allows questions and methods to emerge illustrates the approach. In the Parameter Fixation Strategy reference of Anthropic's bio-research plugin, this option is named "Fix the System".